**Q: Effort level in Claude Code = thinking time?**

Only in part. Lydia Hallie's July 7, 2026 claude.com article says effort means more than "thinking time": the effort level controls how much work Claude does on your request overall. How long the model thinks is one piece of that. The setting also affects how many files Claude reads, the tools it uses, how much it verifies, and how far it pushes through a multi-step task before checking in with you. Changing effort in Claude Code therefore changes the actions taken on the task as well as the length of the reasoning.